**Telling hand-triggered runs from cron firings**

*We compute a reliability figure for a scheduled agent in Claude Managed Agents. Engineers sometimes trigger it by hand. Do those show up in the run history, and can I exclude them?*

They do show up. In Claude Managed Agents (beta), triggering a scheduled deployment through RunDeployment writes a `deployment_run` record, the per-attempt record with a `drun_` ID, just as a scheduled trigger does:

```
POST /v1/deployments/{deployment_id}/run
```

A run started this way has `trigger_context.type` set to `"manual"`. Check that value in your reporting code and leave out the matching runs. Counting every record without that check would mix your engineers' tests into the figure for the cron schedule.